**I passed `--allowedTools "Read"` hoping to lock Claude down to reading files. Is that the right flag for limiting what it can use?**

It's the wrong one. In Claude Code, `--allowedTools` (also spelled `--allowed-tools`) lists tools that execute without prompting for permission. To restrict which tools are available at all, use `--tools`.

Values for `--allowedTools` follow permission rule syntax, which supports pattern matching:

```bash
claude --allowedTools "Bash(npm test)" "Read"
```

With this command, running `npm test` and reading files proceed with no prompt. The allowance has exceptions, such as reads from network paths. One side effect to know about: if you name one of the task-tracking tools in this list, Claude Code also opts the session in.